**Missing Bot JID or Secret Token in a Zoom app**

The Bot JID (the bot's identifier) and the Secret Token (used to verify webhook signatures) are Chatbot API credentials that appear only when the matching feature is on. The Zoom plugin's team-chat environment setup guide traces a Bot JID that is not visible to the Chatbot feature not being enabled, and the fix is to toggle Chatbot ON in the Features tab. A Secret Token that cannot be found means Team Chat Subscription is not enabled, which is fixed in Features → Surface.